Values typed into a configuration file, such as the 1M-token context window or the 128K-token synchronous max output of Claude Opus 5.5, have to be maintained by a person. An application can instead ask Claude Platform about the model's limits and capabilities in code. For Claude Opus 5.5, which has the ID `claude-opus-5-5` on the Claude API, the tool for such queries is the Models API.